A fresh install of Claude Desktop connects to claude.ai, so an agency device needs to be told where to reach Claude for Government. That location is an address built from the Claude for Government host plus one path that never changes, as in `https://<claude-for-government-host>/gateway-api/user/bootstrap`. The `/gateway-api/user/bootstrap` ending has to be present, because the app uses precisely what it was given. The setting that stores this address is named `bootstrapUrl`.